**Worked example: a service-wide bug hunt with Claude Code's dynamic workflows**

Anthropic, in its May 28, 2026 announcement of dynamic workflows as a research preview, names a bug hunt across a whole service as one kind of job that a single agent cannot finish in one pass. Its other example is a migration touching hundreds of files. The steps below trace the bug hunt through the feature as Anthropic describes it, separating what the user does from what Claude Code does.

**The user starts it.** There are two options. The user can turn on the ultracode setting, or can simply ask Claude to create a workflow.

**Claude Code writes the script.** The bug hunt is coordinated by an orchestration script, which is the script that directs how the job is handed out. Claude Code writes this script itself.

**Subagents work in parallel.** Claude Code fans the hunt out to subagents, the additional agents that carry out parts of the larger job. A dynamic workflow can run tens to hundreds of them at the same time, and all of this happens inside a single session.

**Claude Code checks the work.** Results from the subagents do not go straight to the user. Claude Code checks them first.

**The user receives the results.** Only after that check does anything from the bug hunt reach the person who started the workflow.